**Briefing: opinion writing and performance review in Content Studio**

*What it is.* The Claude plugin marketplace lists TechWolf's Content Studio at claude.com/marketplace/plugins/content-studio. By the listing's account, the plugin manages thought leadership content and combines a visual editor, Claude Code skills and utility scripts.

*What it contains.* There are eight skills. Grouped by name, they are:

- Getting started: `content-studio`, `setup-content-studio`
- Brainstorming: `brainstorm-linkedin`, `brainstorm-opinion`
- Writing: `write-blog-post`, `write-linkedin-post`, `write-opinion`
- Analysis: `analyze-performance`

*Opinion work.* Two skills cover it. Ideas come from `brainstorm-opinion`, which looks at LinkedIn posts from the last 30 days and generates opinion piece ideas from them. The listing says to use it for finding opinion topics, brainstorming article ideas, or cross-pollinating content between LinkedIn and opinion pieces. The text itself comes from `write-opinion`, which writes or develops an opinion piece, also called an opiniestuk or op-ed. It is the skill for opinion articles, newspaper pieces and similar long-form opinion content.

*Looking back at results.* Posts that are already published are the subject of `analyze-performance`. The skill identifies what works by analyzing engagement patterns across them. Requests to review performance, to find successful patterns, or to optimize future content are the ones its description names.

*A distinction to keep.* Both `brainstorm-opinion` and `analyze-performance` draw on earlier posts, but the 30-day window is stated for `brainstorm-opinion`, which yields topics, whereas `analyze-performance` yields findings about engagement.